**Where do the S3 Inventory reports for an EFS bucket go? Do I have to create a second bucket for them?**

One bucket is enough. The Terraform file for Claude Platform's Enterprise Frontier Safeguards (EFS) customer-held S3 bucket creates four S3 Inventory configurations, and each delivers its reports back into the bucket it describes. All four run daily, include all object versions and use Parquet format.

| Configuration | Covers | Writes under |
|---|---|---|
| `anthropic-slab` | `slab/` | `inventory` |
| `anthropic-media` | `media/` | `inventory` |
| `anthropic-safeguards-slab` | `safeguards-data/slab/` | `safeguards-data/inventory` |
| `anthropic-safeguards-media` | `safeguards-data/media/` | `safeguards-data/inventory` |

The file's lifecycle rules expire these reports after 14 days.